Two months before an MCP (Model Context Protocol) specification release, a clarification to an already included feature can still go in, but a new feature or a substantial redesign has to wait for a later cycle. Bug fixes and polish are allowed too, provided they stay inside the published scope and merge before hard freeze. This is the period after soft freeze in SEP-3398 (accepted 2026-10-14), which starts when release managers announce the frozen scope together with the proposals that were deferred.